**Worked example: moving a recipe assistant into an iOS 27 app**

Priya has a back-end prototype that calls Claude's Messages API directly, and she wants the same assistant inside a Swift app. She picks Claude for Foundation Models, Anthropic's beta Swift package that lets Apple's `LanguageModelSession` drive Claude. Her prototype does four things, and she checks each against the package's rule: a Messages API capability is offered only if Apple's Foundation Models provider protocol has a way to express it.

1. *Returns a typed recipe.* This carries over through `@Generable` and `generating:`.
2. *Ends the output at the marker `###`.* That is a stop sequence, a string at which generation halts. Apple's protocol has no such concept, so the package offers no way to set one.
3. *Measures each prompt in tokens before sending it.* Token counting is missing for the same reason, so this step cannot be ported through the package.
4. *Places a cache breakpoint and picks a cache TTL (time to live).* The package does prompt caching by itself. She gets caching without writing code for it, but she cannot choose the TTL or where breakpoints go.

Her prototype used the marker only to find where the recipe ended, so a typed result meets that need:

```swift
@Generable
struct Recipe {
  @Guide(description: "Dish name") var name: String
  @Guide(description: "Cooking time in minutes") var minutes: Int
}

let response = try await session.respond(to: "Suggest a weeknight pasta.", generating: Recipe.self)
print(response.content.name)
```

Structured output needs a model whose capabilities include it. All of the package's compiled-in model constants do, and any other model that lacks it causes `LanguageModelError.unsupportedGenerationGuide` to be thrown.